**Couldn’t find that repository, branch, tag, or commit** is the only thing **Validate** shows for a private plugin repository in certain cases in the developer portal for Anthropic's directory. It applies before you've agreed to the source upload (the upload of the repository's source to Anthropic), while your GitHub account isn't connected, can't see the repository, or can't push to it. The portal doesn't confirm that a private repository exists to someone who can't see it.